# Sign-off criteria: is the Claude model × effort cost search finished?

Use this before declaring a winner in an eval-driven search for a cheaper Claude configuration. Each cell in the search is one model tier run at one effort level. The candidate answer is the incumbent, meaning the cell most recently promoted after clearing the quality floor, and its cost c* is the bar that later probes had to be projected to beat.

## Both stop conditions must hold

- Every unprobed cell projects at or above c*.
- The extension trigger is quiet. It fires when the top row's low-effort cell failed and that row's passing cells price near the frontier tier held above the grid. In that case, probe the frontier tier's low cell first, using a projection matched to low effort. The walk moves upward only here, and a tier that the cost-plausibility screen excluded in error has no other way back.

When both hold, the incumbent is the answer.

## The result depends on four mechanisms

Confirm that each was in force:

1. The quality floor was registered before round 1.
2. Cells whose margin over the floor was inside the noise bar (run-to-run spread in baseline repeats) had n >= 2 runs before promotion.
3. Fails inside the noise bar were re-tested before the walk moved to higher effort.
4. Pruned cells were deferred on calibrated projections, not deleted, and stayed open to re-admission.

## Evidence to reject

A report may argue that the tier below the incumbent failed, so the incumbent marks the true boundary. That failure says nothing about whether the incumbent's own pass was real. Stepping down cannot expose a false pass, so look for the repeat run on the incumbent itself.